**Traffic now leaves from a different address**

A landscaping franchise limits access to its Claude Enterprise organization to a list of approved network addresses. Its job-scheduling servers sit in a data center whose outbound traffic exits through a shared gateway, and nobody has checked whether that gateway's address is on the list.

Two permissions belong among the prerequisites for running an MCP tunnel through an HTTP forward proxy. On the network side, the forward proxy must allow the tunnel stack's connections to Anthropic. On the organization side, the IP allowlist needs an entry for the forward proxy's egress address, the address its traffic goes out from. An organization without an IP allowlist skips that second item.

Both apply to any install, new or already running. The franchise's engineer should get the egress address from the network team and have it added to the allowlist along with the other preparation.